**`VideoCanvasManager::CreateVideoWindow()`**

`CreateVideoWindow()` is the method in the Zoom plugin's Windows Video SDK rendering example (anthropics/knowledge-work-plugins) that makes each render target, meaning the window a video is drawn into. It calls `CreateWindowExW` with the `L"STATIC"` window class and the styles `WS_CHILD | WS_VISIBLE | WS_BORDER`, parented to `m_parentWindow`. The 320x240 size is only a starting value, since `UpdateLayout()` sets the real size later.

```cpp
HWND hwnd = CreateWindowExW(
    0,
    L"STATIC",  // Simple static window class
    L"",
    WS_CHILD | WS_VISIBLE | WS_BORDER,
    0, 0, 320, 240,  // Size will be set by UpdateLayout()
    m_parentWindow,
    nullptr,
    GetModuleHandle(nullptr),
    nullptr
);
```